# Same model, different platform: Claude Fable 5.2 rules that depend on where a request runs

Some migration rules for Claude Fable 5.2 hold only on certain platforms. This passage groups them by location.

**Amazon Bedrock.** Bedrock is the one exception for computer use. Everywhere else, Claude Fable 5.2 and Claude Mythos 5.2 return a 400 error for the earlier `computer_20251124` tool, which Claude Opus 5 accepts with its beta header. The replacement is `computer_toolset_20260801`, and the agent loop has to be updated for the toolset as well as the declaration.

**Claude API.** Fast mode, a separately priced speed option, is requested with `speed: "fast"` in Messages API requests. Here, too, the model's 30-day data retention requirement shows up as a specific error: requests from an organization or workspace without that retention return a 400 `invalid_request_error`. A legacy zero data retention (Legacy ZDR) arrangement can use Claude Opus 5, but it can use Claude Fable 5.2 only with Anthropic's express authorization.

**Claude Models on Google Cloud.** The Anthropic managed and Google managed offerings both accept `speed: "fast"` for Claude Fable 5.2. Google Cloud sets its prices on the Google managed offering.

**Claude in Microsoft Foundry.** Fast mode covers deployments hosted on Anthropic, and it is chosen by deployment instead of by parameter. Send requests to a `claude-fable-5-2-fast` deployment with no `speed` field.

**Claude Managed Agents.** An agent moving to Claude Fable 5.2 or Claude Mythos 5.2 loses its `speed: "fast"` setting, which must be removed from the configuration.

**Any other combination.** The "Availability of fast mode" list decides. If the model you are moving to is absent from it, take `speed: "fast"` out of the request.